**Decision guide: choosing a component in the MakeBox for Pinterest plugin**

The MakeBox for Pinterest plugin for Claude includes `connect-pinterest`, `create-pin`, `manage-boards`, `pinterest-insights`, `pinterest-workspace` and `plan-pin-schedule`, along with `makebox-pinterest-manager`. Four common needs map to four of them as follows.

**The question is about the account, the plan or an error.** Use `connect-pinterest`. It checks the MakeBox for Pinterest account, connects or disconnects Pinterest accounts, and explains plans, errors and the monthly allowance of Pins (Pinterest posts).

**Existing content needs tidying.** Use `manage-boards`. Its subject is the user's boards, sections and existing Pins, which it reviews and organizes. The available actions are to list, create, rename, edit Pin text, move and delete. Changes always need the user's approval.

**The goal is to understand performance.** Use `pinterest-insights`. Through MakeBox for Pinterest, it reads analytics, top Pins and trends, and then gives a plain explanation. It makes no forecasts and promises no results, so it is the wrong choice for predicting how a future Pin will perform.

**Several Pins have to be spread over time.** Use `plan-pin-schedule`. It lays out a content calendar across days and boards and schedules each approved Pin with MakeBox for Pinterest. It also manages the queue, where the user can have Pins moved or cancelled and can review results.